Before the first round of tuning a Claude app for cost, a developer needs a numeric threshold for telling real deltas from noise, plus two readings, output-token share and turns per task, for the round-0 diagnostic of the model×effort walk. One activity supplies all of it. The developer reruns the current configuration without changes, sets the noise bar from those results, and reads the two figures out of the transcripts. These runs are the baseline repeats.